**Choosing the right External Keys endpoint in the Claude API**

An organization manages its external key configs through six operations in the beta organization area of the Claude API: create, list, get, update, delete and validate. All of them live under `/v1/organizations/external_keys`. For a config that already exists and is being kept, the questions below pick the call.

**Do you need to see which configs the organization has?** Use List External Keys, `GET /v1/organizations/external_keys`. It lists the external key configs in the caller's organization and needs no ID in the path.

**Do you already hold the ID and want that one record?** Use Get External Key, `GET /v1/organizations/external_keys/{external_key_id}`, which retrieves a single config in the caller's organization.

**Do you want to alter some settings and keep the rest?** Use Update External Key, `POST /v1/organizations/external_keys/{external_key_id}`. It applies a partial update, so the fields left out of the request stay unchanged and do not have to be sent again.

**Do you want to know whether the key works?** Use Validate External Key, `POST /v1/organizations/external_keys/{external_key_id}/validate`. It checks the config against the customer's KMS (key management service) by performing an encrypt/decrypt roundtrip.

Update and validate are easy to confuse, because both use `POST` and both name a config by `external_key_id`. The trailing `/validate` segment separates them: with it the call tests the config against the KMS, and without it the call modifies the config.